Voice memos go in, calendar entries come out: that is the whole job of a scheduling app built on Claude Opus 4.7. It forces a `create_event` tool call and reads the arguments without checking that a call exists.

Claude Opus 5.6 rejects the `tool_choice` types `tool` and `any` with a 400 error, so the app needs another approach. It should set the `tool_choice` type to `auto` and combine that with strict tool use (`strict: true` on a custom tool whose `input_schema` fits the JSON Schema limitations) or with structured outputs. The prompt should spell out when the tool applies, for instance "Use the create_event tool when the memo mentions a date."

One assumption has to be removed from the code. With `auto`, Claude Opus 5.6 might not call the tool, so the app must handle a response containing no `tool_use` block.